**Output formats of grow-pipeline compared**

The grow-pipeline skill in Anthropic's small-business plugin finishes by delivering a pipeline package: the prospect list and the drafted outreach from the run. Claude is told to choose the format from the owner's stored `Output preference`, found in the `## Business context` block. This rule comes from the shared style guide, `../../shared/artifact-style.md`. The skill never defaults to a markdown file.

| Preference | What the owner receives |
|---|---|
| Visual artifact (the default) | An HTML page in the house style |
| docx | The same content as a DOCX file |
| md | The same content as a markdown file |
| notion | A Notion page created via the connector, at a named destination, never overwriting |
| canva | A Canva Doc created via the Canva connector, a new design each run, named with the date, with tables turned into lists |
| Best for skill | The visual artifact |

The HTML page shows prospects found, drafted and sent as stat tiles. The list appears as rows, each with its reason for calling, and an inferred-contact pill (a small label) marks a row whose contact was inferred and not verified. Every drafted message sits in a copy block, so the owner can copy it and send it by hand.

The notion and canva options depend on their connectors. When Notion or Canva is not connected, Claude falls back to the visual artifact and tells the owner that this is the reason.

"Best for skill" resolves to the visual artifact because, as the skill explains, the output "is a list the owner works from, not prose."